**Q: My dashboards from Claude work fine but look like first drafts. What kind of instructions should I put in a Skill to fix that?**

A design Skill, meaning a saved set of instructions and reference files that Claude consults for visual work, can lay out a working method. Have Claude start with a functional version and then elevate it. Tell it to question every choice of typography, color, layout and spacing, and to draw on professional references such as Stripe, Linear, Apple, Bauhaus and Swiss design. You can also ask for specific visual techniques in place of generic defaults, with bold choices balanced by restraint. Finally, specify that you see only the polished result unless you ask to see the design thinking process.